**Questions and answers about the fakechat channel in Claude Code**

*What is it?* Fakechat is a demo channel. A channel is an MCP server that pushes events into an open Claude Code session, and the feature is in research preview.

*What must be in place first?* You need Claude Code installed and authenticated with either a claude.ai account or a Claude Console API key. You also need Bun, since the pre-built channel plugins are Bun scripts; if `bun --version` fails, install Bun. Members of a Team, Enterprise, or managed Console organization depend on an admin enabling channels in managed settings.

*How do I start it?* Enter `/plugin install fakechat@claude-plugins-official` at the Claude Code prompt, exit, and relaunch:

```bash
claude --channels plugin:fakechat@claude-plugins-official
```

The server launches automatically, and the chat page is at `http://localhost:8787`.

*Does the model see what my terminal shows?* The forms differ. The terminal prints an inbound line such as `← fakechat · web: what's in my working directory?`. The model gets a `<channel source="plugin:fakechat:fakechat">` event, where the source value is the plugin's scoped server name.

*How does the answer get to the browser?* Claude calls the `reply` tool that fakechat provides. Approve the first reply if Claude Code asks for permission.

*What changes in non-interactive mode?* Running channels with `-p` turns off tools that depend on terminal input, including multiple-choice questions and plan mode approval, so that the session never stalls waiting for input.